**Re-sending the current `served_version_id` to an already pinned plugin in the Claude Enterprise Plugins API: a pure no-op?**

Nearly, with one hidden effect. When the plugin is already pinned to a version and no version is waiting to be served, posting the currently served version to `POST /v1/organizations/plugins/{plugin_id}` leaves every field as it was. No event is recorded, and the version's content scan is not checked.

The request still marks the pin as set through the API, and no field on the plugin reveals that. The consequence shows up in claude.ai: saves there do not change the served version until someone chooses a version in claude.ai or a publish into the plugin goes through.